Replacing a tunnel's credential and ending the tunnel are different goals on Claude Platform, where MCP tunnels (research preview) route traffic to private MCP servers. For a new credential, you want the current tunnel token invalidated and a fresh one issued while established cloudflared connections stay up. You can then redeploy with the new value and let the old connections drain. The Claude Console button for this is **Rotate token**. For a tunnel that should stop accepting connections right now and never accept them again, the action is **Archive**.